A tooling engineer is automating the setup of new plugin repositories and wants her pipeline to drop starter test files into each one. On her own machine, the setup command interviews her about the plugin, but a pipeline has nobody to interview.

That command is `claude plugin eval init` in Claude Code (v2.1.269 or later). It asks about the plugin, proposes test cases and graders (the pass/fail checks on what Claude produced), tries them and writes the files. It needs a terminal to ask its questions, so that form doesn't fit a CI job. In CI she uses the `--bare` form, replacing `<name>` with her own value:

```bash
claude plugin eval init --bare <name>
```

This produces the blank template, which the plugin's authors can then fill in.